**`container` and `code_execution_20260521` in Agent Skills requests**

The `container` parameter and the `code_execution_20260521` tool are both required on each Claude Messages API request that uses Agent Skills, which are packaged instructions and files for a task. In Python the two arguments are:

```python
container={"skills": [{"type": "anthropic", "skill_id": "<id>", "version": "latest"}]},
tools=[{"type": "code_execution_20260521", "name": "code_execution"}],
```

The `skills` list inside `container` selects which skills are available in the execution container. The tool entry is needed because skills execute via code execution in that container.